**Offline evaluation of analytics agents**

An offline eval, as Anthropic's data team uses the term in its June 3, 2026 article "How Anthropic enables self-service data analytics with Claude", is a simple question/answer pair. The team likens these evals to offline testing for an ML model. They do not tell a team how its online agents perform, but they give a good sense of whether critical gaps exist.

Anthropic deploys two kinds for its own analytics agent. *Dashboard-based evals* cover the questions stakeholders ask most often; Claude generates them automatically and humans then validate them. *Long tail evals* reach the rest of the domain: Claude receives business context such as roadmaps and table docs and produces plausible questions from it. A further supply of candidates comes from real use, because the team continuously harvests each case where a stakeholder corrects the agent in a thread.

The size of the set depends on how complex the business area is and how complex the underlying data model is. The team's advice is to calibrate the count by tracking how well offline accuracy predicts online accuracy. In its experience, returns diminish past a few dozen evals per topic, with "growth" as an example of a topic, and that ceiling drops with each new model generation.

The team sets a demanding target. Offline eval accuracy should be ~100%, and every correct answer should also hit the semantic layer (the compiled metric and dimension definitions) if the organization has one. A caution comes with that target. A near-perfect score does not show that the system will never give a wrong answer. It shows only that there are no obvious gaps, and even that conclusion assumes proper eval coverage.